A developer at a tutoring company is putting video lessons inside the company's website. One tutor wants the fully end-to-end encrypted mode for calls, and another wants to take over a student's mouse to fix a spreadsheet formula while the student sits in a browser tab. The developer wonders whether switching browsers would make either possible.

It would not. The browser-support reference in the Zoom plugin for Claude (partner-built/zoom-plugin in anthropics/knowledge-work-plugins) lists two limits of the Zoom Meeting SDK for Web that hold in every browser. End-to-end encryption (E2EE) is not supported on any web browser. A participant who joined from the web also cannot be remote-controlled, because browsers don't support this. The reference's feature matrix does show TLS 1.2 with AES-GCM encryption in all browsers, and giving remote control works in desktop Chrome, Firefox, Safari and Edge.